**Vault created, credential added, agent still can't use it. What step am I missing? (Go SDK)**

Most likely you haven't attached it. In Claude Managed Agents (beta), you use a vault by passing its ID when you create the session or the deployment. The field is `vault_ids`, which the Go SDK spells `VaultIDs`. Java uses `vaultIds`, PHP uses `vaultIDs`, and C# uses `VaultIds`.

Resist working around the problem by dropping the key into a message, the system prompt, or the agent definition. Keys belong in none of those places, and every secret should be stored in a vault. If the vault is attached and requests still fail, check that both the credential and the environment allow the host.